Saving a JQL issue-search query as a filter in Jira Cloud means posting `name`, `jql`, `description` and `favourite` to `/rest/api/3/filter`. Existing filters are found through `GET /rest/api/3/filter/search`, and the stored `jql` comes back when one is fetched with `GET /rest/api/3/filter/{id}`. For dashboards, passing `my` or `favourite` as the `filter` parameter narrows the list returned by `GET /rest/api/3/dashboard`. These calls appear in the jira-api skill's reference in Anthropic's claude-tag-plugins repository.

```
GET /rest/api/3/filter/{id}
GET /rest/api/3/dashboard?filter=favourite
```